**Q: One of our signing keys has been deleted for good, and nobody remembers what it was called or how it was backed. Is any of that recorded?**

The Claude Compliance API records it in the `platform_signing_key_deleted` activity, which is logged when a signing key is permanently deleted. You retrieve it from the activity feed, `GET /v1/compliance/activities`:

```
GET /v1/compliance/activities?activity_types[]=platform_signing_key_deleted
```

The deleted key's name is in `key_name`, and its tagged ID is in `signing_key_id`. The `algorithm` field gives the algorithm of the deleted key, while `key_backing_type` shows whether its backing type was `IN_MEMORY` or `CLOUD_KMS`. These four fields are all strings. If several keys were deleted, use `signing_key_id` or `key_name` to find the record for the one you lost.